**Choosing tools from task context in your own code**

When the tools offered to Claude should depend on what the current task is about, the developer can run the lookup inside the application. Semantic embeddings supply the matching, so relevant tools are found dynamically and no fixed, complete list has to be sent upfront. Because the search runs in the developer's program, it is described as client-side tool search. The Claude Cookbook covers this implementation in Python in its recipe "Tool search with embeddings".